The Zoom token endpoint, `https://zoom.us/oauth/token`, issues Server-to-Server OAuth access tokens in response to a POST request. The Zoom plugin's authentication-flows guide shows the call with an `Authorization: Basic` header holding base64-encoded `CLIENT_ID:CLIENT_SECRET`, a form-encoded content type, and a body that carries the grant type and account ID:

```bash
curl -X POST "https://zoom.us/oauth/token" \
  -H "Authorization: Basic $(echo -n 'CLIENT_ID:CLIENT_SECRET' | base64)" \
  -H "Content-Type: application/x-www-form-urlencoded" \
  -d "grant_type=account_credentials&account_id=ACCOUNT_ID"
```